A school-administration app lets staff schedule a recurring attendance summary. After they save, the screen should say whether the job is paused and when it runs next. The developer has started pulling in a cron-parsing library to compute those dates.

That library is unnecessary with Claude Managed Agents (beta). The recurring job is a deployment, a resource that starts agent sessions on a cron schedule, and the CreateDeployment response already holds what the screen needs. It includes `status`, `paused_reason`, and `schedule.upcoming_runs_at`, which gives the next fire times.

The app calls `client.beta.deployments.create` in the Python or TypeScript SDK, passing the required `agent` and `environment_id` along with a `schedule`. From the response it displays `status`, shows `paused_reason` beside it, and renders `upcoming_runs_at`, which is nested under `schedule`, as the list of upcoming runs. The SDK sets the `managed-agents-2026-04-01` beta header automatically.